Forty liquidity-risk functions are available to Claude users through a single marketplace plugin. They span seven named areas: the liquidity coverage ratio (LCR), the net stable funding ratio (NSFR), high-quality liquid assets (HQLA), cash flow, the internal liquidity adequacy assessment process (ILAAP), intraday liquidity, and LiqVaR. The plugin that bundles these 40 functions is listed in the Claude marketplace under the name Pyvar Liquidity Risk.